**Comparison: four levels of information in the Sent connector for Claude**

Sent, a messaging connector in the Claude marketplace, reports information at several levels, each with its own tools.

**A single message.** At the narrowest level, Claude can view a message's content, channel, status and delivery events. Those events are queued, sent, delivered, read or failed. The message tools are `messages.get` and `messages.activities.list`, alongside `messages.send` for sending.

**Contacts.** Message counts and success rates by channel belong to the contact features, where the tool list has `contacts.message_summary`. The same group manages the contact records. `contacts.create_many` creates contacts from phone numbers, at most 10 in one call, while `contacts.list`, `contacts.get` and `contacts.delete` list, view and remove them.

**A phone number.** The lookup tool `numbers.lookup` describes the number itself instead of message results. It checks validity, carrier, line type, country, VoIP status and porting details. The Sent listing states that each lookup is paid.

**Overall analytics.** The broadest view covers three measures, with a dashboard tool for each:

- Deliverability rate: `dashboard.deliverability`
- Message volume over time: `dashboard.messages_sent`
- Total contacts: `dashboard.contacts`

The levels answer different questions. Whether one WhatsApp message was read is a matter of delivery events. How success rates differ between channels falls under the contact features, which carrier serves a number is answered by a lookup, and how volume has changed over time is answered by analytics.